Someone who wants structured lessons on working with Claude through Google Cloud's Vertex AI can find them on Claude Academy. The material starts with API access, then moves through evaluating prompts, prompt engineering, tool use, Retrieval Augmented Generation, Claude's features, the Model Context Protocol, and finally agents and workflows, with a final assessment at the end. These eight modules make up the course titled "Claude with Google Cloud's Vertex AI".